A public library's systems librarian leaves a note for `/claude-api latency-optimize`: speed up the catalog assistant while she is out, and keep it under fifty dollars. She worries that she will return to a quicker assistant whose every patron question costs more on the Claude API.

The fifty dollars does not authorize that. A budget for measuring pays for the billed timing runs, covering every run inside it and nothing beyond it. It is a different thing from a cost limit per task, which is how much each completed task may cost. Unless she named such a limit or said she wants speed at any price, the limit that applies is no extra cost.

If she does want paid levers such as fast mode to fit within the limit, she should state a per-task cost limit in the request, separately from the measuring budget.